Safety Case Responses, the responses your team gives to Safety Cases in Enterprise Frontier Safeguards (EFS, in beta), are read-only for Anthropic when they're in your bucket. Anthropic can read them and the Safety Cases too, but its identities can't write or change a Safety Case Response. For a bucket on Amazon S3, that reading happens through the review role.